`blocked_domains` and its counterpart `allowed_domains` are the domain restrictions for web search and web fetch in Claude Managed Agents. They follow rules and can produce validation errors. They are not the only controls in effect: `allowed_hosts` applies within a session, and so do the web settings that the organization has in the Console. Mid-session changes are a further part of this topic.